**My code is written against OpenAI-compatible endpoints. If I point it at Claude Platform on AWS and turn on fast mode, is that all there is to it?**

Both parts of that plan fail. Claude Platform on AWS does not currently offer OpenAI-compatible API endpoints, and fast mode is not currently available there either. They are two of the exceptions to its feature parity with the first-party Claude API.

What the platform exposes is the Claude API surface itself (`/v1/{endpoint}`), with its own base URL, SigV4 or API key authentication, and the `anthropic-workspace-id` header on inference and resource requests. Calls written in the OpenAI-compatible style have to be rewritten for Claude API endpoints such as the Messages API. A workload that depends on fast mode can't get it through this platform at present.